# Troubleshooting: Claude attempts client registration although the server supports CIMD

**Symptom.** Your remote MCP server is set up for a Client ID Metadata Document (CIMD), yet Claude falls back to Dynamic Client Registration (DCR).

**Cause.** Claude normally selects CIMD only when the authorization server metadata advertises two values together:

```json
{
  "client_id_metadata_document_supported": true,
  "token_endpoint_auth_methods_supported": ["none"]
}
```

The list must include `"none"`, because Claude's CIMD client authenticates at the token endpoint as a public client in this case. If either value is missing, the normal result is DCR.

**If your metadata lists `private_key_jwt` without `"none"`.** Claude can present a second metadata document, with a URL ending in `/confidential_client`, and authenticate with a signed client assertion. It can do so without `"none"` on Enterprise Managed Auth exchanges, which connect an organization's users without a consent screen. On other sign-ins this applies only to some servers.

**If only some customers are affected.** When the server URL varies per customer and DCR isn't available, CIMD is the recommended path, and every customer's authorization server must advertise both values. A customer whose server doesn't normally falls back to DCR, which needs a `registration_endpoint`.

**Fixes for a server with no `registration_endpoint`:**

- Expose a `registration_endpoint` so that DCR works.
- Support CIMD by advertising both values.
- Switch to Anthropic-held client credentials (`oauth_anthropic_creds`), provided that the listing doesn't use a URL pattern, where each customer enters their own URL.

**Choosing among the fixes.** If you expect high traffic from the connector directory, prefer CIMD or `oauth_anthropic_creds`. DCR makes Claude register a new client on every fresh connection, which can leave very large numbers of registered clients on your authorization server. The other two avoid the registration call entirely.